**Q: If I follow the MCP protocol correctly, consent and data protection are enforced for me, yes?**

They are not. The Model Context Protocol (MCP) enables arbitrary data access and code execution paths, and it cannot enforce its security principles at the protocol level. The work falls to implementors, who according to the 2026-07-28 specification SHOULD:

1. Build robust consent and authorization flows into their applications.
2. Document security implications clearly.
3. Implement appropriate access controls and data protections.
4. Follow security best practices in their integrations.
5. Consider privacy implications when designing features.

The capitalized SHOULD carries its BCP 14 meaning (RFC 2119 and RFC 8174). Plan to build these safeguards into your own application.